Longer context, more skills and more tools are what models can handle as they get smarter, so constraints on how a commerce agent's instructions and capabilities are placed ease from one model generation to the next. Ali Shazal and Matthew Koen make this observation about their own placement rules while arguing for skills over subagents in Anthropic's September 2, 2026 commerce agents guide.